**Comparison: cognee-digest and cognee-standup**

The Cognee Memory plugin for Claude Code has two components that report on past coding-agent sessions. They are cognee-digest and cognee-standup, and they sit beside five others: cognee-code, cognee-forget, cognee-remember, cognee-search and cognee-recall, for seven in all.

| | cognee-digest | cognee-standup |
|---|---|---|
| Output | A multi-day digest | A standup or status update |
| Built from | The user's own coding-agent sessions | The coding-agent sessions Cognee recorded |
| Breakdown | Sessions per day and project | Per project |
| Files | The most-edited files | The edited files |
| Other content | Every lesson Cognee distilled into the knowledge graph in that window | Prompts, tool calls and what was left open |

The digest looks across a span of several days. It counts sessions by day and by project, shows which files were edited most, and collects every lesson that Cognee distilled into its knowledge graph during that span. A developer who wants to see what the memory learned over those days would find it there.

The standup describes the activity itself, project by project. It draws on the prompts that were sent, the tool calls that were made and the files that were edited, and it includes what was left open. The plugin's description of cognee-standup sets a condition on it: the component is to be used only when the user explicitly asks for a standup.